**Symlinked `.claude-plugin` folder or `plugin.json`**

Keeping a Claude Code plugin's manifest somewhere else, such as a dotfiles directory, and symlinking `.claude-plugin` or `plugin.json` to it can stop a marketplace plugin from loading entirely. If you maintain such a plugin, swap the symlink for a real copy of whatever it points to. You can recognize the situation from the error text: `Plugin not loaded: its manifest ... was not read`, followed by a reason that states where the manifest resolves.